If you want to watch token counts, cost, and host metadata for Cowork or Claude Code while people are working, plan to operate a telemetry collector yourself. Data is sent to it per event, at the time the activity happens, rather than fetched from Anthropic later as the Compliance API's transcripts are. The features that feed such a collector are Cowork's OpenTelemetry logging and Claude Code monitoring.